Ingrid, a support engineer, notices that a thread in her Claude project can't reach the helpdesk. She reconnects the service on her claude.ai account, returns to the thread and finds it still without the helpdesk tools. She considers abandoning the thread and starting over.

Sending a message is enough. In Projects, the public beta on Pro, Max, Ultra, Team and Enterprise plans, Claude starts a thread per task, and threads that run as cloud sessions take their MCP tools from connectors. Connectors are MCP servers connected at claude.ai/customize/connectors. A cloud thread picks up a connector that you add or reconnect after the next message you send it.

Ingrid writes to the thread, "I reconnected the helpdesk, try again," and the thread picks the connector up. She can confirm it at claude.ai/code by selecting **Connectors** from the **+** menu beside the thread's message box.